Holding off on results until a Claude Message Batches API job is done takes a loop with two details to get right in the Anthropic Java SDK. One is reassigning `batch` from `retrieve` on every pass, so each check sees the current state. The other is the comparison: `processingStatus()` hands back an instance of a class, not an enum constant, which calls for `equals`. The value that ends the wait is `MessageBatch.ProcessingStatus.ENDED`.

```java
// batch is the MessageBatch returned by create(...)
while (!batch.processingStatus().equals(MessageBatch.ProcessingStatus.ENDED)) {
    Thread.sleep(60_000); // one minute between checks
    batch = client.messages().batches().retrieve(batch.id());
}
```